# Worked example: testing auto-connect at a published Claude connector's own URL

A team has an MCP server at `https://mcp.example.com` published in Claude's Connectors Directory. They have added Enterprise Managed Auth, the feature Claude labels auto-connect, and want to try it at that URL before Anthropic marks the listing as supporting it. Until the listing is marked, a connector at that address normally shows no **Auto-connect** row, so each tester needs a specific route in. Both testers meet the basic requirement for an end-to-end test: an organization on a Team or Enterprise plan and an Owner or Primary Owner sign-in.

**Priya works in the organization that owns the listing.** She adds the connector to that organization, goes to the developer portal (claude.ai/directory/manage), and opens the listing. The **Auto-connect** card has an entry called **Test in your organization**, and clicking **Set up auto-connect** next to it opens the setup.

**Marco created a separate Team organization for testing.** It doesn't own the listing and doesn't have the connector from the directory. He adds a custom connector at `https://mcp.example.com`, copies the **Organization ID** from **Organization settings > Organization and access**, and emails `mcp-review@anthropic.com` asking for Enterprise Managed Auth to be enabled. His message gives that ID, the listing's name, and whether the product needs a tenant ID.

Once it is enabled, Marco opens the connector, finds the **Auto-connect** row (on the **Configuration** tab if the connector has tabs), and clicks **Set up**. **Identity source** offers **Claude-issued** or **IdP-managed**, which means identity provider-issued. Choosing **IdP-managed** would begin with the first **Setup guide** step, registering Claude and the connector in Okta.